An engineer at an insurance firm already runs a service that screens what adjusters send to Claude. She now wants to screen the actions Claude proposes, and she has started sketching a second URL with its own authentication code.

That second route is unnecessary. With Inference hooks, a feature limited to Claude Enterprise organizations, Anthropic posts signed requests called frames to the organization's AI security server, which replies allow or deny. A prompt frame carries the conversation transcript, and a tool call frame lists the tool calls Claude just produced. Both arrive at the same configured endpoint, with the same headers, signature, and top-level fields, so her existing verification code applies. She can branch on `type` being `"tool_call"`.

For her logs, `session_id`, where it is set, matches on both frames and can link them. The tool call frame has a separate `request_id`, which is opaque, just like the prompt frame's.